**Tool is defined in my Claude API request, never gets called. Why?**

There are two likely causes: a tool name collision, or a schema that is too generic.

Rule out the collision first. Go through your whole tool list and check whether the same name appears more than once.

If every name is unique, look at the schema, which is the description of the input that your tool accepts. An overly generic one gives Claude little indication of what the tool is meant for. Add `input_examples` to the tool definition. These are sample inputs, and they make the intended use concrete, so Claude can see what a real call to the tool looks like.